**Q: What worked examples come with the Zoom plugin's skill for the Windows Video SDK? I need a virtual camera and captions in particular.**

Both are there. The video-sdk/windows skill of the partner-built Zoom plugin (`anthropics/knowledge-work-plugins`) includes ten example guides for the Zoom Video SDK for Windows:

- JWT auth plus session join
- Canvas API video rendering
- screen share subscription, which differs from video subscription
- raw YUV420 video capture
- raw PCM audio capture
- sending raw video (a virtual camera)
- sending raw audio (a virtual mic)
- cloud recording control
- command channel messaging
- live transcription and captions

The virtual camera guide is `examples/send-raw-video.md`, and captions are covered in `examples/transcription.md`.